A task budget changes how an agent's work ends. With this Claude API beta feature (header `task-budgets-2026-03-13`), a supported model such as claude-opus-5-6 receives a running countdown of the tokens left in its agentic loop. As the number shrinks, the model prioritizes the work that is left and finishes gracefully, for example by summarizing its findings or reporting its progress. This helps avoid an agent cutting off in the middle of an action. The budget itself is advisory.